**Extra access for a single Slack channel in Claude Tag**

A Slack channel sometimes needs more than the workspace baseline, meaning the bundles of access it inherits in Claude Tag. An admin grants the difference on the channel's own page by selecting **Add > Bundle** under **Claude's access**. No manual registration is needed for a channel Claude has already been added to, because it shows up beneath its workspace on its own. Admins may see it under an admin-assigned page name, its Slack name, or a raw channel ID. The place to look, at `claude.ai/admin-settings/claude-tag`, is the **Channels** tab.